**I'm new to Indian trains and don't even know which one to book between two cities. Can the RailCore plugin in Claude help with that, or do I need to know the train already?**

You don't need a train in mind. The RailCore plugin for Claude includes a skill named `plan-train-journey`, which plans an Indian Railways train journey between two places on a date, using RailCore. It is meant for exactly your situation: someone asking which train to take, or how to get from one Indian city or station to another by train. The places can be cities or stations, so your question can name where you start, where you want to go and the date of travel.